To learn when a Claude Tag Bundle was attached, read `created_at`, a date-time. To learn where, check `type` first. The value `"slack_channel"` comes with `slack_channel_id` (prefix `slch_`, holding the channel object's `id` and not Slack's `channel_id`), while `"slack_workspace"` comes with `slack_workspace_id` (prefix `slws_`). These fields, plus the object's own `id`, make up the Bundle Target that the Claude API's beta Attach Bundle endpoint returns.